Annotation information about drugs, variants, targets and diseases/phenotypes is gathered in one drug target discovery resource, alongside annotations on credible sets and on two kinds of study: GWAS, short for genome-wide association studies, and molecular QTL, or quantitative trait locus, studies. Their most relevant relationships are included too. This account comes from the Claude marketplace listing for the Open Targets connector, and the resource it describes is the Open Targets Platform.